# Incident review: dynamic workflows switched back on after a tidy-up

**Product:** Claude Managed Agents (beta, header `managed-agents-2026-04-01`), Python SDK. An agent is a versioned configuration. Its `multiagent` block lets it hand work to other agents, as subagents or in dynamic workflows.

**What happened.** A reporting agent stored a `multiagent_20261001` block with dynamic workflows disabled. An engineer removing stale fields ran this call:

```python
cleared_agent = client.beta.agents.update(
    agent.id,
    description=None,
    metadata={"team": None},
    multiagent={"type": "multiagent_20261001", "workflows": None},
)
```

The description was emptied and the `team` key left `metadata`, both as intended. The same request also enabled dynamic workflows, which nobody wanted.

**Cause.** The engineer read `None` as "off". Inside the `multiagent` block, a null resets that one setting to its default, and the default for `workflows` is on. A null removes the block only when it is the value of the whole field: `multiagent=None` in Python, `"multiagent": null` in JSON.

**What would have avoided it.** The call should have left `workflows` out. With `multiagent_20261001` on both the stored side and the request side, the update merges, so any setting that goes unmentioned keeps its stored value, whether it sits at the top of the block or inside `subagents` or `workflows`. That protection does not apply when either side uses the `coordinator` type, where omitted settings take their defaults.

**Review notes for future merges.** Two kinds of input overwrite instead of merging:

1. A `predefined_agents` list in the request replaces the stored list.
2. A setting sent with a new `type`, for example `{"type": "disabled"}`, replaces the stored setting, and the fields it omits take their defaults.

Some agent behavior differs on Amazon Bedrock.